**Where the brief gets its information**

A solo general counsel notices that a draft diligence update names the wrong person as leading the deal. He wants to know which files the update is built from so that he can look in the right place.

He is using the deal-team-summary skill in the corporate-legal plugin of Anthropic's anthropics/claude-for-legal repository. The skill tells Claude to load three sources of context:

1. The deal team briefing section of `~/.claude/plugins/config/claude-for-legal/corporate-legal/CLAUDE.md`, which covers cadence, format and what the business reads.
2. `~/.claude/plugins/config/claude-for-legal/corporate-legal/deals/[code]/deal-context.md`, which holds the deal lead and the timeline. Here `[code]` stands for the deal's code.
3. The current findings in the output of the diligence-issue-extraction skill.

Since the deal lead comes from `deal-context.md`, that is the file he should check. A question about the schedule or format would point to the first file instead.